Anthropic's cash-flow-snapshot skill, in the Small Business plugin, lists the requests it is meant to handle. It applies when a user asks "forecast my cash flow" or "will I make payroll," mentions "runway," or says "cash crunch." The example prompt given in its quick start is "Will I make payroll next month?", which the skill answers with a 30/60/90-day cash flow forecast.